**The `@claude` trigger in Claude Code Action**

`@claude`, the mention that triggers Claude Code Action (`anthropics/claude-code-action`), must be a complete word, because the trigger uses word boundaries. Variations such as `@claude-bot`, `@claude!` or `claude@mention` won't work. The exception is a workflow that customizes `trigger_phrase`, the setting that changes which text starts the action.